**Q: My historian export cuts off a bit before the machine actually failed. I'm guessing the Claude for Manufacturing breakdown skill is meant to flag that instead of treating what's there as the failure. Is that correct?**

Yes. The breakdown-diagnosis skill in Anthropic's Claude for Manufacturing plugin tells Claude to verify that the sensor window, the period of readings pulled from before the failure, covers the failure event. If the window does not cover it, Claude is instructed to say so and not to reason from adjacent data as if it were the event.

Readings from near the failure therefore should not be presented to you as a record of the failure. The diagnosis can still go ahead, since the skill is described as running usefully with no sensor data at all.